Whether a bond counts as cheap or rich in the LSEG Financial Analytics Plugin depends on one subtraction. If the bond's G-spread, its spread against the risk-free yield curve, exceeds the credit curve spread at the same maturity, the difference is positive and the bond is cheap. If it falls below, the difference is negative and the bond is rich. The plugin's `/analyze-bond-rv` command calls this difference the residual spread.